While copying a sample into his startup's codebase, a founder notices that a generated file of resource IDs never shows up in version control. He wonders whether he should leave it out of his own repository as well.

The file is `claude-lock.json`, the lockfile that `ant apply` from the `ant` CLI writes to record the IDs of the agent and environment it creates. The `anthropics/claude-quickstarts` repository ignores it because every reader creates their own resources. His case is different, and the webhook-demo README under `managed-agents/self-hosted-sandboxes/` says so: "In a project of your own, commit it." The lockfile remembers which resources the files became, and that memory is what lets a later `ant apply .` publish a new version of the same agent after its file is edited.